A policy analyst at a think tank is writing a brief on how AI developers learn what their systems do once released. He needs to state accurately why Anthropic studies usage data and what limits it places on that work.

Anthropic performs aggregated, privacy-preserving analysis of data for two purposes: to gain insight into the real-world impacts of AI systems, and to understand the usage patterns of its own products. It does so while maintaining user privacy and the confidentiality of sensitive information. The system to name in the brief is Clio, which Anthropic presents as one example of this approach. He should therefore describe Clio as an instance of a broader practice.

For completeness, the brief can add that a separate, safety-focused version of Clio produces results linkable to individual accounts, under strict access controls.